Every pause of a public library's interlibrary-loan agent pages the same developer, and many pages need no action. He wants to tell "waiting for a librarian" apart from other stops.

In Claude Managed Agents (beta), the `session.status_idled` webhook fires for any idle reason. The reason itself is in the session's events. He lists them with these parameters to get the latest idle event:

| Parameter | Value |
| --- | --- |
| `types` | `session.status_idle` |
| `order` | `desc` |
| `limit` | `1` |

The event is `session.status_idle`, without the final "d" of the webhook name. If its `stop_reason.type` is `requires_action`, the session is waiting on him, and `stop_reason.event_ids` lists the events it is waiting on. That condition is the one worth paging for.